**Q: I came across Pipe17 in the Claude marketplace. What is it, and what does adding it to Claude do?**

A: The Pipe17 connector gives Claude access to Pipe17, which its marketplace listing describes as "the connected OMS for brands and 3PLs." OMS is short for order management system, and 3PLs are third-party logistics providers. The listing sums up the connector's purpose in one line: "Search, analyze and act on orders, inventory and fulfillments in Pipe17." In practice that covers three kinds of work. You can have Claude find records in your Pipe17 account, examine them to answer a question, and take certain actions, such as creating a sales order or recording a fulfillment.